Turning off "Email updates from Anthropic" in a Claude Enterprise organization stops the emails that help members get more from Claude, such as new features, tips, and occasional offers. It does not stop transactional notices. Members continue to receive account, security, billing, and legal emails, and they continue to receive sign-in links, whether the setting is on or off.